**Q: Our tooling team did all the setup for Claude Code, so I assumed we'd send the announcement. Does it matter whose name is on it?**

It matters. Anthropic's Claude Code communications kit recommends lining up a C-suite sponsor, such as the CTO, CIO or SVP Engineering, to send or co-sign the launch announcement. Launches that go out under an executive's name consistently see higher open rates and faster first-week activation than the same message from an admin or tooling team. An executive send also signals a company priority rather than an optional experiment.

The kit includes an executive-sponsor variant in email and Slack/Teams formats. That variant should go out under the executive's name and from their account. The `#claude-code` channel and its named owner still handle questions.